**I put our finance credentials in their own bundle in Claude Tag, so they're walled off from other channels now, correct?**

Having a separate bundle doesn't do that. In Claude Tag, isolation comes from where the access applies, not from the bundle that groups it. If your finance bundle applies only to one private Slack channel, Claude's sessions in every other channel run as if those credentials don't exist. Apply the same bundle to a workspace, or to all of Slack, and every channel beneath that level gets the access. Look at the places where the bundle applies, and limit them to the private channel if you want the credentials confined there.